Tariq, a student writing a class report on how AI companies guard user information, uses Claude Free himself. He copied Anthropic's published safeguards into a table and was about to label it "everything Anthropic does."

That label would be wrong. Anthropic says it uses a variety of industry-standard security measures to protect the data of consumer users (Claude Free, Pro and Max, plus Claude Code used from those accounts), and it presents the named measures as "including but not limited to." They are examples, not a complete inventory. For his table, Tariq can follow Anthropic's own two groupings. System security holds items such as network segmentation and anti-malware protection. Organizational security holds items such as annual employee training and regular security assessments.